**`budget` and `usage.list_cost`: cap and running total**

`budget` is the object holding a Claude Managed Agents session's spend cap, present when a cap was set at creation. Its amount is in cents, so "500" is $5, and an update request can only change or remove it. The running total is kept elsewhere, in `usage.list_cost`, which prices cumulative consumption at public list rates as `{amount, currency}`. That `amount` is also in cents (minor units) and is delivered as an integer string rather than a number.